# How to run an in-product survey in Claude Enterprise

An in-product survey asks members, inside Claude, what they use it for, what it is worth to them and where they are stuck. You can then compare the answers with your spend data.

**Before you start.** Primary Owners, Owners, Admins and custom roles with Analytics view access can create surveys and see results. Surveys are not yet available to organizations that use customer-managed encryption keys (CMEK).

1. Go to Analytics > Surveys > New survey.
2. Choose the audience: all members or specific groups.
3. Choose where the survey appears: Claude Cowork, chat or both. In Cowork it is a card between tasks, and in chat it follows a reply. It never interrupts a running task, and each user sees it only once.
4. Set the start and end dates.
5. Write questions that serve a spending decision. Ask a group that is often at its limit what it uses Claude for before you move its cap up or down. Ask how much time Claude saves on key workflows, and use the answers as value-per-run estimates when you calculate the ROI of skills. Ask where Claude isn't helping, since the answers often point to a connector, skill or model setting to change.
6. Watch results while the survey is live: response rate, a breakdown by surface and group, bar charts for multiple-choice questions and a feed of written answers that you can filter by group.
7. Export to CSV if you want the data elsewhere.

**Warnings.** Responses are not anonymous, because the export lists each respondent's email. They go to your organization's admins, and Anthropic accesses them only as needed to run the service. Regulated data such as PHI does not belong in responses.